A recipe app has an agent that builds month-long meal plans, and the developer wants to read what the stronger model tells the fast one so she can debug odd menus. All she sees is an encrypted string. She uses the advisor tool in the Claude Messages API (beta header `advisor-tool-2026-03-01`) with `claude-opus-5-6` as advisor, which returns encrypted advice that only the executor, the working model, can read. To see the guidance, she needs an advisor model that returns plaintext, such as `claude-opus-4-8`:

```json
{"type": "advisor_20260301", "name": "advisor", "model": "claude-opus-4-8"}
```

The advice then arrives as an `advisor_result` with a readable `text` field. One condition applies: her executor must accept that advisor as a valid pair. Some executors accept only advisors that return encrypted advice, and with one of those her application has no plaintext option.